**Confirming recovery and keeping the lessons**

An incident handled in a chat channel ends with a check that the metric has recovered and a post-mortem kept for next time. Claude performs the check over MCP (Model Context Protocol) and posts in the thread that the metric has returned to baseline. The post-mortem goes into a lessons file under version control so later investigations can draw on it. Claude does this when working through Claude Tag, the public beta currently available in Slack.